Deepa inherited a phone integration from a contractor who has left, and she suspects some of its API calls and webhooks are due for migration. She opens the Zoom Phone skill of the Zoom plugin in the anthropics/knowledge-work-plugins repository and needs to find the right file without reading them all.

The skill's source map pairs each topic with the documents that cover it. The API and webhook migration timeline, which is her concern, lives in `references/deprecations-and-migrations.md`.

The same map directs her elsewhere for later questions. App setup and OAuth are handled in `SKILL.md` and `environment-variables.md`. Smart Embed lifecycle and events are split between `examples/smart-embed-postmessage-bridge.md` and `references/smart-embed-event-contract.md`. For the call handling admin API she would read `references/call-handling-patterns.md`, and CRM sample validation is covered in `references/crm-sample-validation.md`.